After teaching `take_finished` to gather partial output from a flood simulation, a hydrology developer considers the job done. It isn't. He is adding progress updates (new output sent while a call still runs) to Anthropic's sample Python loop for async tools on the Claude Messages API, and `take_finished` only waits for and collects results.

The function `add_results`, which writes results into `messages`, needs work as well. It has to follow the rules for a response that the application leaves out of `messages`. To apply them, it must tell a call's first running result from a progress update. The first running result is the immediate answer to the simulation call, and an update comes later with output. Checking `status` can't separate them, because `status` is the same in both. His code needs another way to know which kind of result it holds.